Marisol runs long database migrations with Claude Code and already chats with the session from her phone through a bridge she built. Whenever Claude needs approval to run a command, though, the session waits until she walks back to her desk.

Her bridge is a two-way channel, an MCP server that pushes messages into a Claude Code session and sends replies out. Permission relay forwards approval prompts through it, and adding it takes three components:

1. A `claude/channel/permission: {}` entry under `experimental` capabilities in the `Server` constructor.
2. A notification handler for `notifications/claude/channel/permission_request` that sends the prompt through the platform API.
3. An inbound check that turns `yes <id>` or `no <id>` into a `notifications/claude/channel/permission` verdict.

She should declare the capability only if the channel authenticates senders. Channels are in research preview, and Team and Enterprise organizations must explicitly enable them.